Fourteen Claude models can operate a desktop through the Messages API outside of beta on the Claude API, on Microsoft Foundry hosted on Anthropic, and on both the Anthropic managed and Google managed forms of Claude Models on Google Cloud. By family, they are Claude Fable 5.2, 5.1, and 5; Claude Mythos 5.2, 5.1, and 5; Claude Opus 5.6, 5.5, 5, and 4.8; Claude Sonnet 5.6, 5.5, and 5; and Claude Haiku 5.5. The feature that supplies this screenshot, mouse, and keyboard control is the computer use tool.